Grace, an office manager, added her company's room-booking tool to Claude by pasting its URL. When she asks to see the booking map, Claude shows a list of web addresses and asks whether she allows them. She isn't sure what the request has to do with the map.

The tool is a custom connector, one that a user adds to Claude by URL. Its MCP App shows the map as an embedded site, a website loaded in an `<iframe>` inside the app's view. Where embedded sites are available for custom connectors, Claude lists the origins that the developer declared for the view and asks the user to allow them. The map loads only after Grace allows its origin in the conversation.

Embedded sites for custom connectors are available to a limited set of organizations, and not in every conversation, so others may not see this request.